**Q: How do I tack a few rules onto Claude Code's prompt in the Agent SDK? Need both TS and Python.**

Use the `claude_code` preset, the system prompt of the Claude Code CLI, with `append`.

TypeScript:

```typescript
systemPrompt: { type: "preset", preset: "claude_code", append: "..." }
```

Python:

```python
system_prompt={"type": "preset", "preset": "claude_code", "append": "..."}
```

Replace `...` with your instructions, which are added after the preset. This method allows additions only, so you can't remove parts of the preset with it. In return, the preset's tool guidance and built-in safety both stay intact. The appended text lives in your code and applies to that session only.